**I keep all my invoices in BillingMart. If I hook it up to Claude, what am I actually connecting, and do I need to learn commands?**

You are connecting Claude to your own BillingMart workspace. BillingMart's MCP server, offered as a plugin in the Claude marketplace, sits between the two and lets you manage billing and business records through natural language. That means you describe what you want in ordinary words, for example asking Claude to find a client or to draft an invoice, and the server supplies the tools that carry out the request in BillingMart. The records involved are the ones in the workspace of the connected user.